Three people at a growing language school write emails to students, and each picks slightly different blues, fonts and image sizes. Kenji, the school's operations lead, wants one written standard that everyone follows so that class reminders, newsletters and event notices look as if they come from the same place.

The email-brand-template-system skill in the Email Template Design – Automations.app plugin, listed in the Claude marketplace, builds a reusable brand email design system. Per the listing, that system has three parts. Color and typography tokens are named values for the brand's colors and type. Text and image rules set how copy and pictures are handled. Documented template variants record the different versions of the template. With those in place, Kenji's colleagues can work from shared tokens, rules and variants in place of their own guesses.